A travel-planning chat app already shows Claude's replies as they are written. Its developer now wants Claude to look up the weather too, without giving up the live text.

The streaming helper in the Anthropic Python SDK, `client.messages.stream()`, accepts tools. Each entry in `tools` has a `name`, a `description` and an `input_schema` that describes its parameters. The request below uses `claude-opus-5` and sets `tool_choice={"type": "any"}`. Looping over `stream.text_stream` prints the reply text as it arrives.

```python
client = anthropic.Anthropic()

tools = [
    {
        "name": "get_weather",
        "description": "Get the current weather in a given location",
        "input_schema": {
            "type": "object",
            "properties": {
                "location": {
                    "type": "string",
                    "description": "The city and state, e.g. San Francisco, CA",
                }
            },
            "required": ["location"],
        },
    }
]

with client.messages.stream(
    model="claude-opus-5",
    max_tokens=1024,
    tools=tools,
    tool_choice={"type": "any"},
    messages=[
        {"role": "user", "content": "What is the weather like in San Francisco?"}
    ],
) as stream:
    for text in stream.text_stream:
        print(text, end="", flush=True)
```